Slide text should be easy to scan, so plain lines with no bullet symbols count as a text dump to be avoided. An illustrative example of the incorrect form:

```
Consumer mobile/web apps (Duolingo, Babbel, Memrise, Busuu)
B2B enterprise platforms (Speexx, Rosetta Stone Enterprise)
Online tutoring marketplaces (Preply, italki, Cambly)
```

In the corrected illustration, each category is preceded by a bullet symbol and its examples in parentheses move to an indented line beneath it. The contrast is drawn in `formatting-standards.md`, a reference in the Pitch Agent's pitch-deck skill in anthropics/financial-services.